Role intake, Phase 1 of the job-post-builder skill in Anthropic's Small Business plugin, has Claude collect ten fields about a position. They are role title, team and function, key responsibilities, must-have qualifications, nice-to-have qualifications, location and remote policy, compensation range, existing JD (job description) or template, offer delivery preference, and interview process. All of them are gathered before research or writing starts.